Planning notes for a veterinary clinic network's appointment assistant say: "Reuse the certificate each service already has, and show it to Anthropic to log in." The clinics run SPIRE, the open-source implementation of the SPIFFE workload identity standard, and the certificates in question are X.509-SVIDs.

That plan needs one change. Anthropic's Workload Identity Federation (WIF), which lets a SPIFFE workload authenticate to the Claude API, accepts JWT-SVIDs only. A JWT-SVID is the workload's SPIFFE identity issued as a signed JSON Web Token. X.509-SVIDs are not accepted.

The assistant therefore has to have JWT-SVIDs available to it. Under SPIRE, a workload obtains one on demand from the Workload API, for example with the `FetchJWTSVID` call, asking for the audience `https://api.anthropic.com`. That token is what the assistant presents to Anthropic's token-exchange endpoint.